**What a Cowork plugin tells Claude**

A plugin in Anthropic's Cowork, a bundle of skills, connectors, slash commands, and sub-agents, is a way to give Claude four kinds of direction. It conveys how the user likes work done, which tools and data Claude should pull from, how critical workflows should be handled, and what slash commands to expose. Anthropic says the result for a team is better and more consistent outcomes than setting a goal alone.